**My request bodies get bulky from embedded PDFs, and those same files are hosted publicly anyway. Any lighter way to get Claude to cite them?**

Yes: reference the PDF by its address. The citations feature of the Claude API accepts a `url` source on the `document` block, so the request carries a link in place of base64 data:

```json
{
  "type": "document",
  "source": {
    "type": "url",
    "url": "https://assets.anthropic.com/m/1cd9d098ac3e6467/original/Claude-3-Model-Card-October-Addendum.pdf"
  },
  "title": "Document Title",
  "citations": { "enabled": true }
}
```

Notice how small `source` is. It holds two keys, `type` and `url`, with neither the `media_type` nor the `data` field that the base64 form has. The API extracts the PDF's text and chunks it into sentences, so the file still needs extractable text; a scan without any can't be cited.